Anyone looking for an unsuffixed, user-level scope or a `:master` scope for team operations in Zoom Revenue Accelerator will find neither in the Zoom plugin's granular-scopes reference (Anthropic's knowledge-work-plugins repository). Deal endpoints offer both `zra:read:deal` and `zra:read:deal:admin`, but team management is listed with `:admin` scopes alone, as in `zra:read:team_list:admin`. That holds for every endpoint in the Zoom Revenue Accelerator Teams group.